**Q: Our shared client wrapper documents "effort defaults to medium" for every Claude model. True?**

Not for all of them. On the Claude API, the effort parameter, which steers adaptive thinking, defaults to `medium` on Claude Haiku 5.5, Claude Sonnet 5.6 and Claude Opus 5.6. Claude Fable 5.2 is different and defaults to `high`. Claude Haiku 4.5 has no default at all, because it doesn't support the effort parameter. Your wrapper's docs need three cases: `medium` for those three models, `high` for Claude Fable 5.2, and not supported for Claude Haiku 4.5. On that legacy model, thinking is controlled through manual extended thinking with `budget_tokens` instead.